Claude's research feature creates in-depth reports by synthesizing information from multiple sources. Those sources span both the web and the user's integrations, which are the services connected to Claude. Research is optimal for comprehensive information gathering that requires five or more tool calls (single uses of a tool, such as a search) over 1-3 minutes.